An IT administrator at a university lab is trying out a Claude plan and assumes that a trial comes with a built-in ceiling on what automated pull request reviews can cost. She hasn't configured anything.

That assumption is wrong. Claude Code Review has no monthly spend limit of its own until one is set, and this holds on a trial of a plan too. To create one, she goes to claude.ai/admin-settings/usage and configures the limit for the Claude Code Review service. The limit covers the whole organization, so all of the lab's repositories count against the same amount. Once it runs out, or once what's left is less than the expected cost of one review, Code Review skips reviews and developers see a comment on the pull request.